To let Claude make one Microsoft 365 change, like sending a particular email, while still being asked about the next one, use the approval that covers only the change in front of you. After reading what Claude is requesting through the Microsoft 365 connector, pick **Allow once**; a new prompt comes the next time around.